**Meaning of the minimum age message in the Claude mobile app**

*Question:* Claude app on my phone shows a minimum age requirement message. What triggered it?

*Answer:* Your app store did. When the Claude mobile app displays that message, the store on your device, either the App Store or the Play Store, has identified you as under 18. The store makes that identification from your account information. Because Anthropic requires users to be at least 18 to create and use a Claude account, an under-18 identification may leave you unable to sign up or to sign in through the mobile app.